The IP allowlist of a Claude Enterprise organization applies to the connect tokens of MCP tunnels. Any tunnel install that uses a connect token therefore needs an entry on the allowlist. A research preview tunnel's token is treated differently: the allowlist places no limit on where that token works. This is one of the points to check before migrating from the research preview.